Claude Security, Anthropic's product for scanning a codebase for vulnerabilities, gives teams control over both the scope and the timing of a scan. A scan can be scoped to a specific directory. Teams can also configure scheduled, recurring scans, which provide ongoing coverage without anyone having to kick off each scan manually.